**Canceling a `CompletableFuture` from the Anthropic Java SDK**

The `CompletableFuture` returned by an async Claude API call in the Anthropic Java SDK, such as `client.async().messages().create(params)`, also controls the work behind the call. On Java 9 or later, canceling that future aborts the call's HTTP request and stops any retries. The SDK itself supports Java 8 and later, so this behavior has a higher version requirement than the library does.